**New to this. If we use Claude Desktop with Bedrock or Google's Agent Platform, does a prompt hop through some relay first? And where else does the conversation end up?**

In Claude Desktop on third-party (3P), the mode that sends inference to your own provider, requests for Google Cloud's Agent Platform or Amazon Bedrock go directly from the user's machine to the regional endpoint you configure. Conversation data has three destinations: that endpoint, the local disk, and, optionally, an OpenTelemetry collector that you have configured to receive exported session activity. Keep one variation in mind. In an SSH remote session, where Claude Code runs on a remote host, that host sends the session's inference requests and stores its conversation.